More than 4 million developers get access to all major AI models through one unified interface offered by a single company, according to Anthropic's November 14, 2025 announcement of structured outputs for the Claude Developer Platform. That company is OpenRouter, which Anthropic featured as the customer spotlight when it launched the schema-matching feature in public beta.